**Q: Which headers does the beta batch creation endpoint on the Claude API take?**

The beta Create a Message Batch endpoint, `POST /v1/messages/batches`, accepts four optional headers:

- `anthropic-version`, a string
- `anthropic-beta`, an array of `AnthropicBeta` values
- `anthropic-user-profile-id`, a string
- `anthropic-workspace-id`, a string

One caution concerns `anthropic-user-profile-id`. In the Messages API, that header names the user profile whose customer is billed when a request's `billing_policy` sets `"bill_to": "user_profile"`. Message Batches does not currently support billing the customer behind a user profile, so a request in a batch that sets that value gets an `errored` result even though the endpoint accepts the header.